**Questions and Answers: Prevention, Response and Human Judgment in Agent Security**

These answers reflect Anthropic's Zero Trust for AI agents guide.

*How does prevention differ from monitoring and response?*
The difference is timing. Monitoring and response catch a threat after it has emerged, and prevention stops it before it starts.

*Which controls does the guide describe as prevention?*
It names two. Input validation blocks manipulation attempts at the boundary, so malicious instructions are rejected before an agent processes them. Output controls constrain what an agent can produce.

*Do output controls still help once an attack has worked?*
Yes. They limit data leakage and harmful actions even when attackers succeed in compromising agent behavior.

*What can happen when an agent starts acting out of character?*
Where behavior baselines (records of normal behavior) and anomaly detection are combined with automated response, an agent that deviates from its established patterns can trigger automatic privilege reduction or full shutdown before it causes damage.

*Who determines what that automated response is?*
The organization should define it. It should be appropriate for the risk and designed for minimal operational impact.

*What incident work should models do?*
The guide's rule is "automate the bookkeeping around incidents, not the decisions." Models should take notes, capture artifacts, pursue parallel investigation tracks and draft the postmortem.

*What remains with people?*
Humans should make three kinds of calls: containment, disclosure and customer communications.